**Microsoft Foundry as the inference provider**

Microsoft Foundry can serve as the inference provider, the service that answers model calls, for a self-hosted Claude Managed Agents server. The server then connects to Foundry, while Anthropic still operates the model and processes the calls. Anthropic's data use terms apply to those calls under both of Foundry's hosting options. Microsoft's terms apply too, covering your use of Foundry.